**The `[names]` tag in the Claude Code debug log**

`[names]` is the text to search for in the Claude Code debug log when you want to know which skill or custom command name Claude Code refused. Start Claude Code from your shell with debugging on, then search the log:

```bash
claude --debug
```

Interactive sessions also show a startup notice saying that names were refused. Once you have renamed the folder or file, or edited the `name:` line, restart the session. The restart is unnecessary when the file is in a directory that Claude Code watches for changes.